When a program targeting Claude Platform on AWS fails before `client.messages.create(...)` ever runs, a required setting may be absent. Leaving out the region or `workspace_id` makes the SDK throw at client-construction time, so nothing has travelled over the network. Supplying both values, as constructor arguments or through `AWS_REGION` and `ANTHROPIC_AWS_WORKSPACE_ID`, resolves it. A wrong `workspace_id` is a separate case to check when the server answers with a 403. The `ant` CLI is an exception that does not throw on a missing workspace ID.